Checking an investment memo before a committee meeting means knowing where each figure originated: which platform supplied it, on what date it was pulled, and which filing or transcript contains it. When Claude wrote the memo, the way to get this is to ask Claude for source citations in the same conversation. It can follow each number and claim to its origin, for instance the analyst report behind a statement about margin expansion. Drafting memos from connected financial platforms draws on Claude Enterprise capabilities, and provider licenses may be needed.